**Q: I keep seeing a "Checked, nothing wrong" block under the Data problems table on our morning pulse page. What goes in it, and why aren't those items counted?**

That block holds class 6 mismatches, which the morning-plant-pulse skill in Claude for Manufacturing calls genuine one-sided records. They aren't problems, so they appear only in that separate block after the table, with no row number and outside the count. There is one exception. When a class 6 record has `contradicted_by` set, it goes in the numbered table and its count, described as "one-sided, contradicted by" the named record, and never under "Checked, nothing wrong". A record's class is decided from its own type and dates, never from a part number someone recognises.